# Intuit Developer plugin for Claude: questions and answers

**What is Intuit Developer in the Claude marketplace?**

Intuit Developer is a plugin listed in the Claude marketplace on claude.com, where an "Add to Claude" link lets a user add it. Its listing sums up the purpose in one line: "Build and test integrations with Intuit APIs." According to the listing, the plugin helps developers set up an Intuit API integration from an AI-enabled development environment. The intended user is a developer who is connecting software to Intuit's APIs, and the guided flow leads toward that developer's first call to the QuickBooks API.

**I've never called the QuickBooks API before, and honestly I'm not sure where to begin. Would the Intuit Developer plugin walk me through it, and which steps does it cover?**

Yes, guiding a newcomer to a first QuickBooks API call is the onboarding flow that the Intuit Developer plugin's listing describes. The listing names nine parts of that flow: developer authentication, workspace selection, app setup, scope selection, OAuth setup, sandbox setup, API discovery, endpoint details and first request generation. The earlier items in that list deal with signing in, choosing a workspace and scopes, and preparing an app, OAuth and a sandbox. The later ones cover finding an API, reading the details of an endpoint and producing the first request.

**My understanding is that once I add Intuit Developer to Claude, I can use it to manage my company's live QuickBooks books. Is that right?**

No, that falls outside what the plugin is meant for. The Claude marketplace listing for Intuit Developer says: "It is designed for developer onboarding and API setup, not for managing QuickBooks business workflows or production accounting data." The plugin serves a developer who is preparing an integration with Intuit APIs, through steps such as app setup, OAuth setup and sandbox setup. Running a business's QuickBooks workflows and handling its production accounting records are both excluded from the stated purpose.

**Intuit Developer plugin: app tools?**

There are three in the plugin's Claude marketplace listing:

```
Intuit_developer_app_create
Intuit_developer_app_read
Intuit_developer_app_update
```

All three share the prefix `Intuit_developer_app_`, and their names end in create, read and update. App setup is one of the steps in the plugin's onboarding flow toward a first QuickBooks API call. No app tool for deletion appears among the plugin's 12 listed tools. The only tool name ending in delete is `Intuit_developer_sandbox_delete`, which belongs to the sandbox group. The listing gives these tools by name only, without parameters.

**Am I correct that the Intuit Developer plugin has separate tools for resetting a sandbox and for deleting one?**

Correct. The Claude marketplace listing for Intuit Developer shows `Intuit_developer_sandbox_reset` and `Intuit_developer_sandbox_delete` as two different tools. They belong to a set of four sandbox tools:

```
Intuit_developer_sandbox_create
Intuit_developer_sandbox_delete
Intuit_developer_sandbox_list
Intuit_developer_sandbox_reset
```

With four of the plugin's 12 tools, sandboxes form the largest group by name prefix. Sandbox setup is also among the steps through which the plugin guides a developer on the way to a first QuickBooks API call. The listing names the tools without describing exactly what a reset changes or what a deletion removes.

**I've integrated plenty of OAuth-based APIs. Leaving aside apps, sandboxes and QuickBooks API lookup, what else does the Intuit Developer plugin expose to Claude?**

Three tools remain among the 12 that the Claude marketplace lists for Intuit Developer: `Intuit_developer_connectivity_status`, `Intuit_developer_oauth_details` and `Intuit_developer_workspace_read`. Their names point to connectivity status, OAuth details and reading a workspace. Two of those subjects also appear in the plugin's onboarding flow for a first QuickBooks API call, which includes OAuth setup and workspace selection. `Intuit_developer_workspace_read` is the only listed tool with workspace in its name, and `Intuit_developer_oauth_details` is the only one with oauth in its name.

**So some of the Intuit Developer plugin's tools are aimed at the QuickBooks API itself, right? How many of them?**

Right, two of the 12 tools listed for the Intuit Developer plugin in the Claude marketplace are named for the QuickBooks API:

```
Intuit_quickbooks_api_search
Intuit_quickbooks_api_describe
```

Both begin with `Intuit_quickbooks_api_`, while the other ten begin with `Intuit_developer_`. One is named for searching and the other for describing, and the plugin's onboarding flow includes API discovery and endpoint details as steps. Despite the QuickBooks name on these two tools, the plugin is designed for developer onboarding and API setup, and its listing rules out managing QuickBooks business workflows or production accounting data.